**Q: New to the Diversion plugin here. Am I right that there's a command to see the plugin's checkpoint state for the session I'm working in?**

Yes, that's correct. The command is:

```
/checkpoint-status
```

It shows the Diversion plugin checkpoint state for the current session. Diversion is a plugin in the Claude marketplace that links Claude Code conversations to commits in Diversion and synced Git repositories.

The plugin includes another slash command, `/ask`, which has a different job: it investigates the AI conversations behind commits, files or features. For the checkpoint state of the session you have open, `/checkpoint-status` is the command to run.